**Q: What skills do I actually come away with from Claude Academy's AI course for life scientists?**

AI Fluency for Scientists (beta) names three abilities that you should have by the end:

- **Getting help with sensitive data.** You learn to get help analyzing such data without sharing the data itself.
- **Requesting checkable answers.** You learn to ask for answers that show the code, the assumptions and the sources, so that you can verify them.
- **Delegating a workflow.** You learn to hand off a whole workflow and then test whether the result can be trusted.

The course is aimed at working bench, computational and clinical scientists, and you practice mostly through hands-on exercises in Claude.